A developer who has built extensions for Claude in her coding work is asked to make one for the company's recruiting team, who use a desktop app instead. She wonders whether she must learn a new format and which parts recruiters will actually benefit from.

The format carries over. The create-cowork-plugin skill in Anthropic's knowledge-work-plugins repository states that the plugin schema for Claude Cowork, a desktop app for doing knowledge work, is shared with Claude Code's plugin system.

The skill points to a particular mix of components for Cowork. It says Cowork users will usually find skills the most useful, and its component table marks agents as "uncommonly used in Cowork" and hooks as "rarely used in Cowork". For the recruiting plugin, her starting point is therefore skills at `skills/*/SKILL.md`. Agents at `agents/*.md` and hooks in `hooks/hooks.json` remain part of the schema if a need arises.